**Get Slack Workspace (Claude Tag, Anthropic beta API)**

Get Slack Workspace retrieves one Slack workspace and its settings.

```
GET /v1/organizations/claude_tag/slack_workspaces/{id}
```

Without extra parameters, `settings` holds what the workspace itself stores, and a null setting is one that the workspace does not set and inherits. With `include_inherited=true`, `settings` holds what applies in the workspace once the organization's Slack defaults are taken into account. That form of the request fails with 503 if a settings level could not be read.